**Does `continue_unthreaded` only matter for unsupported requests, or does it change anything else in the thread helper?**

It has a second effect. In the Claude SDK helper for message threads (beta), `thread_not_found` on a continue request triggers a replay: the full conversation goes out in a new create request. Sometimes the very first continue request after that replay returns `thread_not_found` again, which suggests the API might be unable to store that conversation.

If you created the helper with `unsupported_request_behavior` set to `continue_unthreaded` (those are the Python names), it stops using `thread` at that point. Leave the setting off, and the helper replays the whole conversation on every turn. A tool runner that creates its own thread has the setting on by default.